**Choose the identity provider's label before people start creating resources**

Relabeling an identity provider on a self-hosted Claude Managed Agents server looks harmless, since the label shows up in log lines. The same label, however, is part of the creator that the server records for every resource. Settle on it while setting up single sign-on, and leave it unchanged once people have created resources. The label is the `name` field of the provider's entry under `auth.issuers` in the settings file.